`listen.public_url` in Claude apps gateway's `gateway.yaml` is the gateway's external `https://` origin. It is required for any non-loopback bind, such as the `0.0.0.0` host in the Google Cloud example. The gateway builds the `redirect_uri` for the identity provider and its own discovery document from this value alone. `X-Forwarded-*` headers are never used for either one.

```yaml
listen:
  host: 0.0.0.0
  port: 8080
  public_url: https://claude-gateway.internal.example.com
```